The `max_tokens` parameter must exceed the thinking budget whenever extended thinking is enabled for Claude. The thinking budget, passed as `budget_tokens`, is the most tokens Claude can use for reasoning. With a budget of 1024, `max_tokens` must be at least 1025, so setting the two to the same number breaks the rule. The Claude Academy course "Claude with Google Cloud's Vertex AI" flags this requirement as important.